**Batch of 25 scans, each 4000 px tall, rejected by the Claude API. Do I split the batch or shrink the scans?**

Either approach works. Once a request contains more than 20 images, a stricter per-image dimension limit replaces the usual 8000x8000 px maximum and applies to every image in that request. An image over it is rejected with an `invalid_request_error` whose message refers to "many-image requests" and states the current limit in pixels.

To stay under the limit on all platforms, pick one:

- Resize each scan so that neither width nor height exceeds 3,000 px.
- Send 20 or fewer image and document blocks per request.

When splitting, remember that resent images from earlier turns and images inside `tool_result` content count toward the 20.